Claude Desktop's device management policy is separate from Claude Code's mobile device management (MDM) policy, and it is the wrong place for Desktop's SSH settings keys. When a user signs in with a Claude account, Desktop ignores `sshConfigs`, `sshHostAllowlist` and `disableDesktopLocalSessions` if they appear in its own policy. Admins keep the three keys out of it and deploy them through Claude Code's managed settings on each user's computer.